An e-commerce search startup calls Claude from one Google Cloud project and keeps its bucket in a second. It created no encryption key. Its developer has two project numbers and isn't sure where each belongs.

The startup is setting up Enterprise Frontier Safeguards (EFS), a beta feature (Preview on Google Cloud) that stores retained prompts and responses in its own bucket. The data controls update, which needs admin access, takes the number of the project that calls Claude as its first argument. Each region's bucket name and bucket project number come from Terraform's output. Key IDs are given per region under `cmek`, the customer-managed encryption key settings, which a platform without a key leaves out. In the Python SDK:

```python
client = anthropic.Anthropic()

controls = client.beta.organization.providers.google.projects.data_controls.update(
    "123456789012",  # project that calls Claude
    storage={
        "type": "enabled",
        "buckets": {
            "us": {
                "project_number": "BUCKET_PROJECT_NUMBER",
                "bucket_name": "YOUR_BUCKET_US",
            },
        },
    },
)
```